**Blocking S3 and Cloud Storage copies**

Copies in S3 or Cloud Storage that use an AWS or Google Cloud key can be blocked at Claude Code's self-hosted Agent Proxy, though on a best-effort basis rather than as a guarantee. Each entry in the proxy's secrets file should still allow only the hosts it needs. To add this extra measure, turn on the `storage` type of block.